Hana built an internal Claude Code plugin and, to skip publishing, pointed its npm source at a git repository. One of its dependencies was a folder on a shared drive. After a teammate updated Claude Code, the install stopped working.

The cause is a change in Claude Code 2.1.286, dated September 30, 2026. From that release, plugin installs refused npm sources that are git repositories or folders. Plugin dependencies were also restricted: Claude Code installs them only from registry packages.

For Hana's plugin to install through an npm source, that source has to be something other than a git repository or folder, and each dependency has to be a package in a registry. Her practical fix is to publish the plugin and the shared-drive dependency as registry packages and reference those. Running `claude --version` tells her teammate which version they are on.